`enabled: false` turns off `web_search` or `web_fetch` in the agent toolset of Claude Managed Agents (beta). Each tool is configured separately, so one can be disabled while the other stays available. For a restriction short of disabling, the toolset offers `allowed_domains` and `blocked_domains`, also per tool. All three settings work in both environment types. That includes self-hosted environments, where the environment itself does not limit the two web tools.